In Claude for Manufacturing, the `root-cause-capa` time-alignment reference holds that the timestamps of the historian, the MES (manufacturing execution system), the ERP (enterprise resource planning system) and the maintenance system are all valid, because each system answers a different question. Trouble starts when they go onto one timeline unreconciled. In the reference's illustration, a bearing that failed at 14:10 sits next to a tolerance excursion at 18:10, and the four-hour gap disappears into a confident sentence about causation.